**Q: Which app lifecycle events do I need to pass along to the Zoom Contact Center SDK on iOS?**

Four of them, according to the `contact-center/ios` skill in the partner-built Zoom plugin for Claude. The skill makes forwarding app lifecycle calls one of its hard guardrails and names these:

- `appDidBecomeActive`
- `appDidEnterBackgroud`
- `appWillResignActive`
- `appWillTerminate`

The second name appears in the skill as `appDidEnterBackgroud`, without the "n" in "Background", and it is reproduced here in that spelling. App lifecycle bridging is also one of the uses that the skill's description lists for the Zoom Contact Center SDK for iOS. The skill is in Anthropic's `anthropics/knowledge-work-plugins` repository.